**Q: Does `/radio` work in Claude Code on Bedrock? A teammate told me it's unavailable there, and also unavailable if telemetry is off.**

Your teammate is describing older behavior. Claude Code 2.1.251, released August 28, 2026, made the `/radio` command available on Bedrock, Vertex AI, Foundry, and Claude Platform on AWS. That release also made it available when telemetry is disabled, so both of the limits you were told about were lifted. If `/radio` is missing for you, check your installed version with `claude --version`.